**First checks for a Claude Tag federated connection**

Troubleshooting a connection made through Claude Tag's **Federated agent access** (a gateway, AWS role, Google Cloud identity, or authorization server) begins with setup details that have nothing to do with federation. The admin confirms that the connection applies to the channel where Claude is being used. When the connection is a gateway, the admin also confirms that the scope's custom instructions name the gateway's address, since that is how Claude knows the gateway exists. These checks come before looking at console messages, thread errors, or rejection logs.